# Test plan: covering the schema failure branch of a TypeScript Claude client

**Goal.** Verify that a TypeScript service using Claude structured outputs (JSON constrained to a schema) behaves correctly at `stop_reason: "schema_enforcement_failed"`, which models later than Claude 5.5 can return when a response doesn't match its schema. Real occurrences are rare, so the plan forces one.

**Live test.** Send a short prompt to a model that returns this stop reason, with the following raw JSON schema:

```json
{
  "type": "object",
  "properties": {
    "next": { "$ref": "#" }
  },
  "required": ["next"],
  "additionalProperties": false
}
```

No JSON can satisfy it, since every object is required to contain another object. Set `max_tokens` to 1,024 or more, or the request can stop at that limit before the intended failure. Recursive schemas aren't supported. The API accepts this one, but it belongs in this test only.

**Expected result.** With streaming on or off, `content` is empty or holds only thinking. With no `text` block present, the SDK helper's `parsed_output` is `null`, so assert that the service checks the stop reason before reading it.

**Gaps that need other tests.** The live request never produces truncated JSON or strict tool calls, so two behaviors go unexercised:

- When the JSON is cut short, `client.messages.parse()` raises `AnthropicError` in TypeScript (`pydantic.ValidationError` in Python), and so does a stream helper with an output format. The error doesn't name the stop reason. The service should catch it, or call `client.messages.create()` and check the stop reason before parsing.
- A stream helper's final message can end with a `tool_use` block whose `input` is incomplete.

**Cost.** Each live run is billed like any other request.